**We're a small PPC agency with a handful of clients. I gather Adspirer Search Ads isn't limited to a single company's account, right?**

Right. The Claude marketplace listing for Adspirer Search Ads says the plugin manages multiple brands and client accounts. It names two audiences that the product is built for: in-house teams and PPC (pay-per-click) agencies. An agency like yours is therefore one of its stated users, as is an in-house marketing team that advertises several brands. The advertising it manages runs on Google Ads and Microsoft Advertising (Bing Ads).